Several settings of the anthropics/commerce-agents merchant agent behave differently on the Claude Agent SDK than on the Messages API. `thinking_mode` is not applied, and the effort goes in `options.effort` instead. Memory extraction does not happen automatically; a host that wants it calls `toolset.memory`. The config's analysis budgets have no effect on analysis either, which is delegated to a subagent with its own context and access to the read tools once `enable_analysis` is set. In `merchant_agent_sdk` that subagent is named `run-analysis`.